**Which site deletes a Claude Enterprise admin key?**

*Question:* Our company is on Claude Enterprise, and I've just moved our member-management script onto a fresh admin key. Everything works. I'd like to clean up the previous key now, and I was about to look in the Claude Console. Am I headed to the right place?

*Answer:* You want claude.ai. An Enterprise Admin API key, the credential for managing a Claude Enterprise organization, is deleted on the API settings page at https://claude.ai/admin-settings/api-access. In the menus, that is **API** under **Organization settings**, the same page where such keys are created. The Claude Console's Admin keys page is where Console Admin API keys are deleted. Since your script's calls already succeed with the new key, deletion is the only step left.